The Admin role in the Claude Console is required to apply for Enterprise Frontier Safeguards (EFS, in beta) on Claude Platform on AWS. The applicant selects it while signing in from the AWS Console. Beyond Admin, the applicant needs the Organization Admin role in each Claude organization that the company already linked in the Verification Portal, Anthropic's site for applying to programs.